An engineering manager has three people connecting their terminals to the company's Azure-hosted Claude models, each in a different position. One wants something to copy and paste, one refuses to keep a secret in a file, and one launches the tool from a program that has already signed in.

Claude Code supports three authentication methods for Microsoft Foundry, chosen by security requirements, and each suits one of them:

- **API key:** copy a key from the Microsoft Foundry portal and set it as `ANTHROPIC_FOUNDRY_API_KEY`.
- **Microsoft Entra ID:** Claude Code gets tokens through the Azure SDK default credential chain, for example from an `az login` session, so no API key is stored.
- **Bearer token:** another process obtains a Microsoft Entra ID access token, which is passed in `ANTHROPIC_FOUNDRY_AUTH_TOKEN`.

A bearer token, when set, takes precedence over the other two methods.